The `LSP` tool is how Claude navigates code in Claude Code when a code intelligence plugin has a language server running. LSP stands for Language Server Protocol, the protocol through which the plugin connects Claude Code to the server. The tool looks up symbols through that server, which lets Claude find definitions and references by symbol instead of by text search. It is read-only. Code navigation works in terminal sessions, and cloud sessions don't have it.